**Which beta header MCP tunnel requests need**

Before a request can use the research-preview Tunnels API in the Claude API, for example to archive an MCP tunnel with `POST /v1/tunnels/{tunnel_id}/archive`, it has to include a specific beta header. In curl, the option that adds it is:

```bash
-H 'anthropic-beta: mcp-tunnels-2026-06-22'
```

The header name is `anthropic-beta`, and the required value is `mcp-tunnels-2026-06-22`. Changes to this API can arrive without a deprecation period.